**Timeline: fine-tuning Claude 3 Haiku in Amazon Bedrock, 2024**

**July 10, 2024: preview announced.** Anthropic announced that customers could fine-tune Claude 3 Haiku in Amazon Bedrock. Fine-tuning means training a customized version of a model, and here it let a business adapt the model's knowledge and capabilities so that it became more effective for specialized tasks. At the time, Anthropic called Claude 3 Haiku "our fastest and most cost-effective model."

**Scope at the preview launch.** The feature was offered in the US West (Oregon) AWS Region. It supported text-based fine-tuning with context lengths up to 32K tokens. Vision capabilities were not part of the launch; Anthropic said it planned to introduce them in the future. Customers requested access in one of two ways: by contacting their AWS account team, or by submitting a support ticket in the AWS Management Console.

**A customer's outlook on the same date.** Thomson Reuters, a global content and technology company whose customers are professionals in legal, tax, accounting, compliance, government and media, said it had already seen positive results with Claude 3 Haiku. Its comments on fine-tuning looked forward. Joel Hron, Head of AI and Labs, said: "By optimizing Claude around our industry expertise and specific requirements, we anticipate measurable improvements that deliver high-quality results at even faster speeds."

**November 1, 2024: general availability.** Anthropic added an update to its July announcement stating that fine-tuning Claude 3 Haiku in Amazon Bedrock was generally available. The region, context length and access route listed above describe the July preview.